Nothing in the reply to a project delete identifies the chats that the delete touched. For a project in claude.ai's new projects experience, one ongoing conversation coordinated by Claude, the affected chats may belong to any project or to no project. The export that precedes the Compliance API's Delete project call therefore covers the owner's chats, selected by user alone. A Claude Enterprise caller gets that set from `GET /v1/compliance/apps/chats?user_ids[]={user_id}`, substituting the owner's ID and leaving `project_ids[]` out. That request is the List chats endpoint.